Two squads at an outdoor-gear marketplace both say that they "run Claude Opus 5.6 on Amazon's cloud," yet their config files hold different model strings and their upgrade calendars disagree. A platform engineer is asked to find out who is wrong.

Both can be right, because there are two separate offerings:

| | Claude Platform on AWS | Amazon Bedrock |
| :-- | :-- | :-- |
| ID for Claude Opus 5.6 | `claude-opus-5-6` | `global.anthropic.claude-opus-5-6` |
| Lifecycle | Anthropic's first-party model lifecycle | Dates set by Bedrock |

Claude Platform on AWS takes Claude API model IDs rather than Bedrock-style IDs. Where the Claude API has an alias for a model, it uses the dateless form. The engineer should record which offering each squad uses, keep the matching ID, and track lifecycle dates separately for the two.